# How to run the Resume Generator demo for the Claude Agent SDK

The Resume Generator is a demo in the `anthropics/claude-agent-sdk-demos` repository, in the `resume-generator` directory. It uses the Claude Agent SDK with web search capabilities to generate a professional resume for a person whom you name on the command line. The demo is installed and started with npm.

**Step 1: Install the dependencies.**

```bash
npm install
```

**Step 2: Start the demo with a name.** The person's name is passed as an argument to `npm start`, in place of the placeholder shown here:

```bash
npm start "Person Name"
```

For someone called Maria Alvarez, the command becomes `npm start "Maria Alvarez"`.

**Step 3: Let the research run.** You supply the name, and the demo looks up the background itself. It gathers four kinds of information about the person: their current role, their past experience, their education and their skills.

**Step 4: Open the result.** The finished resume is a professional 1-page document in `.docx` format, the Word document file type. The demo saves it at this path:

```
agent/custom_scripts/resume.docx
```

In total, the procedure takes two commands, one argument and one output file, which is named `resume.docx` and sits in the `agent/custom_scripts` directory.